**When someone finishes a Claude Academy course, do I get a new record with a new ID?**

*I figured each change creates a fresh row, so I was going to match on email plus course title.*

No, the record is the same one. An enrollment is one member's record in one course, and it keeps its `id` when it changes. Match on that value (such as `acen_01HXYZABCDEFGH`) to connect an enrollment from a later Admin API run with what you stored before. Email addresses and course titles can change, which makes them weaker keys.

The SDKs name the field `ID` in C# and Go, and `id()` in Java. The enrollments endpoint is open only to Claude Enterprise organizations, excluding those with HIPAA readiness enabled.